**Any examples of Claude agents in security operations?**

Tines is one. It is a workflow orchestration and automation platform for security and IT teams, and Anthropic's guide "Building Effective AI Agents" says it built agentic workflow systems with Claude. The agents handle workflow logic dynamically, during execution. By Anthropic's account, this collapsed complex multi-step security operations into single-agent operations, meaning that one agent carries out work that had been spread over several steps. The guide says the change corresponded to a 100x time-to-value improvement.